The team behind a market-research tool shows the final summary the moment a big batch job finishes, but users often see an empty panel.

The tool uses dynamic workflows in Claude Managed Agents (beta), where the agent starts a workflow run to handle many pieces of work on separate threads. The run's end, reported by `workflow_run.status_ended`, comes before the agent's response to it. The agent receives an ending notice, and the session usually remains `running` while the agent takes its turn on that notice. The panel should wait for that turn.

The order has exceptions. A `session.status_idle` with `requires_action` or `retries_exhausted` can arrive first, so the first idle is no proof that the summary exists. An interrupt or the session budget can also hold the notice. After an interrupt, if the agent's turn never comes, send a `user.message` or read the run's `result` yourself.